"No dose modifications are planned for this study. If unacceptable toxicity occurs, study intervention will be discontinued per Section 7." That fixed wording stands in for a full dose modification subsection when a trial involves a device, a simple intervention or a fixed-dose drug without modifications. The full version, roughly 300 lines, is reserved for interventions that need it: complex chemotherapy, immunotherapy and targeted therapy with known toxicities. This rule governs Section 6.2 in protocols that Claude drafts with the clinical-trial-protocol skill from Anthropic's anthropics/healthcare GitHub repository.